Students using Olek's Java tutoring app watch a spinner while Claude thinks through a hard physics problem. He wants a live figure showing how much thinking has happened so far, and his current trick of counting streamed characters feels crude.

The thinking-token-count beta fits this case. Version 2.34.0 of the Anthropic Java SDK, released on 2026-05-21, added support for it. The beta gives estimated tokens in thinking block deltas when streaming, deltas being the incremental pieces of a thinking block that arrive over the stream.

Olek needs 2.34.0 or later and a streaming request, since the estimates come in streamed deltas. He should keep two limits in mind: the feature was added as a beta, and the numbers are estimates, so his display should label them as approximate.